**`sandbox` and `sandboxclaim` objects: leave them alone**

The `sandbox` object carries the `/workspace` volume with it when it's removed, and on Kubernetes other than GKE so does the `sandboxclaim` object. A manual stop of a self-hosted Claude Managed Agents sandbox therefore deletes the pod and nothing else. Any pod of the same session that shows `Terminating` has to be stopped too. Since `/workspace` can go away with such a pod, settle whether to copy the session's files before you act on it.